# Worked example: from idea to checked UI in Claude Code

A developer working in the terminal is adding a file upload screen and adapts prompts from the Claude Code prompt library at each stage.

**Stage 1: the spec.** The library's interview prompt uses per-workspace rate limits as its example, so she substitutes her feature:

```
I want to build a file upload flow. interview me about implementation, UX, edge cases, and tradeoffs until we have covered everything, then write the spec to SPEC.md
```

**Stage 2: a clickable prototype.** She has a mockup image. Pasting, dragging and @-mentioning are all valid ways to supply it, and she drags it in before sending:

```
here is a mockup. build a working prototype I can click through, matching the layout and states shown
```

**Stage 3: implementation with a self-check.** The next prompt needs Claude to be able to render the result and screenshot it. The Desktop app includes that ability, but she is in the terminal, where the options are the Chrome extension or a Playwright MCP server. She installs the Chrome extension, provides the final design image, and sends:

```
implement this design, then take a screenshot of the result, compare it to the original, and fix any differences
```

**Stage 4: one remaining defect.** She notices an overflow on a phone-sized layout. The library's model for this case is `the login button extends 20px beyond the card border on mobile. fix it.`, which names the element, the size of the error, what it is measured against, and where it appears. Her version keeps those four parts:

```
the upload button extends 12px beyond the card border on mobile. fix it.
```